**How can Claude's old reasoning survive a summary? The messages it was reasoning about are gone.**

It depends on who wrote the summary. In the Claude API, models with preserved thinking run a prefix check, which tests each earlier thinking block against the conversation that produced it. Compaction swaps part of that conversation for a summary, so you might expect the check to fail. It accepts the swap when the API itself wrote the summary, and the thinking in kept turns (the turns after the compaction block) can stay valid. A summary written by your own code fails the check. Other conditions also apply, such as unchanged kept turns, `system` and `tools`. The feature is in beta (header `compact-2026-09-04`) on supported models such as `claude-opus-5-6` and `claude-sonnet-5-6`.